February 28, 2027 is the deadline for one group of verified security teams in Claude Console to satisfy Anthropic's updated security requirements. Missing it switches off their program access until the requirements are satisfied. The deadline applies to Cyber Verification Program (CVP) participants with Defense Access, the tier for work such as security operations, incident response, and malware analysis.